A gap between an account's computed closing figure and its actual ending balance counts as an unexplained item, and the instruction to Claude is "surface it, don't plug it", so the difference is reported instead of being filled with a balancing amount. The test is `X + A + B − C − D + E + F = Y`: beginning balance X, plus additions A and accruals B, less reversals C and payments D, plus reclasses E and FX translation F, must equal ending balance Y. This footing rule belongs to the roll-forward skill in anthropics/financial-services.